Version 22 of Node.js and version 1.6.0 of the `ant` command-line tool are the minimums for one of Anthropic's Code with Claude workshops, and newer releases of either also qualify. Alongside them, a participant needs Docker, where no specific version is set beyond being recent and either Docker Desktop or OrbStack will do, and an Anthropic API key obtained at platform.claude.com/settings/keys. Those four items are the prerequisites for Eval-Driven Agent Development, the workshop on evaluating a slide-generating Claude Managed Agent.